**I assumed Claude's theme had thin, medium and thick border widths for MCP Apps, like most design systems I've used. What are those tokens called?**

That scale doesn't exist in Claude's style variables for MCP Apps. MCP Apps are interactive interfaces shown inside a Claude conversation, and the host client gives them a single border width token as a CSS custom property: `border-width-regular`, set to `0.5px`. Note that the regular width is half a pixel rather than a full pixel.

Reference it together with a border color token:

```css
.card {
  border-color: var(--color-border-primary);
  border-width: var(--border-width-regular);
}
```